A fallback model, in Claude Platform terms, is the model that takes over after a Claude API request has been refused. Two points about it are specified in the Fallback models reference topic. The first is eligibility, meaning which models can take over a refused request. The second is what a developer has to change in the request once a fallback model takes it on.